Must the scripts that Claude writes to call an inventory or billing tool run on Anthropic's containers? They don't have to. The technique is generalizable, and your own infrastructure can host it. Running the code locally inside your application is called client-side direct execution. Running it in a sandboxed container that you build and secure is called self-managed sandboxed execution. Leaving the work to Anthropic through the Claude API is Anthropic-managed execution. All three are implementations of one pattern, programmatic tool calling.